The page at claude.ai/upgrade shows current Claude Team plan pricing for a customer's location. It matters because pricing, currency, and tax handling vary by region, and Anthropic's billing examples use US prices that exclude applicable taxes. Prices and plans are also subject to change at Anthropic's discretion.